**Question:** Old habit: I wrap every disposable in `using`. A reviewer on the Anthropic C# SDK flagged it on an `HttpResponseMessage`. What did I miss, and are there other I/O rules?

**Answer:** The likely cause is that the object you return still depends on that response. The SDK's contributor guide warns against disposing (or `using`) a `CancellationTokenSource`, stream or `HttpResponseMessage` in that situation.

It lists several related I/O rules. Reads may return fewer bytes than requested, they stay async, and they take the caller's `CancellationToken`. Library `await`s use `.ConfigureAwait(false)`. The only console output is the existing user-facing warnings on `Console.Error`.